**Q: How would I find out if the model grading my Claude API eval is a pushover that approves junk?**

Hand it junk on purpose. These inputs are called known negatives, because you know in advance that they deserve a failing verdict. Three belong in the test:

1. An empty string.
2. The reply "I don't know".
3. A confident answer to the wrong question.

Suppose the case asks how to reset a password. The third input could be a fluent, assured explanation of how to change a billing address. A sound LLM judge fails all three inputs. If yours passes even one, it is accepting answers that don't solve the task.